The frontend-design skill in anthropics/claude-plugins-official opens by giving Claude a role: design lead at a design studio known for handing every client a distinct visual identity that is not mistaken for anyone else's. In this framing the client has already turned down proposals that felt cliché or templated and is paying for a distinctive point of view. The skill therefore asks for deliberate, opinionated choices about palette, typography and layout that are specific to the brief, and it says to take aesthetic risk if justified.